**Q: My HTTPS check for the Claude Desktop older-servers change shows a real cipher name, but there's also a `sigalg` line starting with `DSA`. We're fine since a cipher was found, aren't we?**

```bash
openssl s_client -connect git.example.com:443 \
  -cipher ECDHE+AESGCM -groups P-256:P-384:P-521 \
  </dev/null 2>&1 | grep -E 'Cipher is|sigalg'
```

The server still needs work. A `sigalg` value that starts with `dsa` or `DSA` means you need a certificate from a certificate authority that signs with ECDSA or RSA. Results are read in order and the first match applies, and the DSA result comes ahead of the "cipher name, no change needed" result. Run the check again once the new certificate is in place. This holds for Claude for Government and Claude Desktop on third-party (3P).